Halfway through a long negotiation-practice session, a sales-training app wants to turn Claude's reasoning off for the easy closing turns. The app runs each session as a message thread on the Claude API, using the `thread` field, so that switch is not available. The `thinking` setting is fixed for the life of a message thread, and it has to be chosen at the start. Two subfields can still vary. One is `display`, which sets what text the thinking blocks hold. The other is `block_binding`, part of preserved thinking, which needs the `thinking-binding-controls-2026-08-01` beta.

The app also lists the advisor tool in `tools` for hard objections. There the reach of `thinking` is limited in another way: it applies to the executor only, so editing it does not configure the advisor.